**Q: I name each Kubernetes Job after the session ID in my Claude Code `spawn-runner` hook so I never get duplicates. Is that the right key?**

No. Deduplicate only on `CLAUDE_RUNNER_ORDER_ID`, an opaque key that is unique per spawn request and safe for Kubernetes resource names. Redelivery of one request must spawn at most one runner, so derive a deterministic name and let your platform reject the duplicate:

```bash
name="runner-${CLAUDE_RUNNER_ORDER_ID}"
```

Every re-request for a session repeats the same `CLAUDE_RUNNER_SESSION_ID` with a new order ID. A workload named by session ID therefore isn't created again while the first one exists. Use the session ID for logging and routing. `CLAUDE_RUNNER_ACCOUNT_ID` isn't a dedup key either. This applies to on-demand runners in self-hosted environments, a public beta on Team and Enterprise plans.